**Session tool runner: the spans it produces at startup**

The session tool runner in the Anthropic SDK lists and streams the events of a Claude Managed Agents session when your application starts it. An OpenTelemetry trace records those two operations as `anthropic.sessions.events.list` and `anthropic.sessions.events.stream` spans. In an example trace of one `POST /chat` request, the list span runs briefly at the start, while the stream span stays open for nearly the whole trace.